**Q: My `PreToolUse` script already screens shell commands in Claude Code, so the ones embedded in skills are covered too, aren't they?**

They aren't. `PreToolUse` hooks don't fire for injected commands, the shell commands that run while a skill or a command such as `/security-review` loads (written as `` !`<command>` `` in a skill's file). To log or block them with the script you already have, add the same script to the `PreSkillShellCommand` event, available in Claude Code v2.1.332 or later.

Keep it on both events. In auto mode, an injected command that would otherwise need approval doesn't run during loading, and Claude can run it afterward as a tool call, which fires `PreToolUse` instead.